**Layout of a preserved-thinking capture directory**

Each `.jsonl` file in a preserved-thinking capture holds a single conversation, and each line in it is one Claude API request body. A file in this layout is what the diff script takes as input:

```text
python3 shared/preserved-thinking-migration/prefix_diff.py captures/conversation-0001.jsonl
```

Ten to thirty such files are sufficient for diagnosing history edits that invalidate `thinking` blocks on models like Claude Fable 5.1. The same conversations are reused as the test slice that is replayed against the API.